The Microsoft Dataverse plugin leaves tool selection to the coding agent, according to its listing on claude.com. The agent automatically picks among four options depending on the task. MCP (Model Context Protocol) is used for straightforward reads and writes. The Python SDK takes high-volume operations and analytics. The Dataverse CLI handles data-plane commands and MCP proxying, and the PAC CLI covers solution and tenant operations. The listing says this removes the complexity of manual tool selection.